**C2PA Content Credentials on code execution output**

C2PA Content Credentials are carried by supported image, video, and audio files that Claude produces through the code execution tool, when you retrieve those files through the Files API on the Claude API. Text has its own marking: output generated by Claude Fable 5.1 and Claude Mythos 5.1 carries Anthropic's text watermark. Both were announced on September 1, 2026, and neither calls for changes to your requests or to how you handle responses.